After a network timeout, Diego's overnight script at a publishing house sent the same removal request twice. The second attempt came back "not found" and paged him at three in the morning.

His script uses the Claude Compliance API's Delete Code Artifact endpoint, `DELETE /v1/compliance/apps/code/artifacts/{artifact_id}`. Repeating a delete on a Code Artifact that has already been deleted returns 404 rather than a second 200. If the first request went through, the 404 on the retry is normal behavior.

Diego should be careful about treating every 404 as success, though. The endpoint gives the same status for an Artifact that doesn't exist or that belongs to another parent organization. His error handling also needs a branch for 403 with error code `deletion_not_allowed`, which replaces the 404 when the server cannot delete in every organization that the key reaches.